Priya runs the platform team at a logistics company and wants every Claude Code metric tagged with a department and a cost center. Her first draft used semicolons between the labels and double quotes around each name, and she wants to know the correct format before rolling it out.

Claude Code reads custom telemetry labels from the `OTEL_RESOURCE_ATTRIBUTES` environment variable. It is written as key=value pairs separated by commas. The pairs may contain only US-ASCII characters, and six kinds are excluded even from that set: control characters, whitespace, double quotes, commas, semicolons and backslashes. Priya's semicolons and inner quotes both break the rules. A valid version looks like this:

```bash
export OTEL_RESOURCE_ATTRIBUTES="department=engineering,team.id=platform,cost_center=eng-123"
```

The commas here only separate pairs. If a value needs a character outside the allowed range, she percent-encodes it, for example `%20` for a space.